**I execute a Managed Agents custom tool in my own Python code. How do I get it into my traces so it matches the SDK's tool spans?**

Because the Claude SDK didn't run the tool, you create and name that OpenTelemetry span yourself. Reuse the SDK's attribute convention and it lines up with tool-runner spans in dashboards. Here `call` is the `agent.custom_tool_use` event, `tracer` is your OpenTelemetry tracer, and `get_latest_version` is your tool function:

```python
with tracer.start_as_current_span(
    f"run_tool {call.name}",
    attributes={
        "gen_ai.operation.name": "execute_tool",
        "gen_ai.tool.name": call.name,
        "gen_ai.tool.call.id": call.id,
        "anthropic.session.id": session.id,
    },
):
    output = get_latest_version(**call.input)
```

The alternative is the `client.beta.sessions.events.tool_runner()` helper, which runs tools for you and emits `anthropic.custom_tool_use <name>` spans carrying these same attributes. Tracing is in beta, so names and attributes may change.